A freelance backend developer has been given three values by a client: an ID, a secret and an account identifier. Before writing any code, he wants to prove from a terminal that they produce a working token.

The partner-built Zoom plugin in Anthropic's knowledge-work-plugins repository has a command for this in its REST API runbook. It obtains an S2S (server-to-server) access token:

```bash
curl -X POST "https://zoom.us/oauth/token" \
  -H "Authorization: Basic $(printf '%s:%s' "$ZOOM_CLIENT_ID" "$ZOOM_CLIENT_SECRET" | base64)" \
  -H "Content-Type: application/x-www-form-urlencoded" \
  -d "grant_type=account_credentials&account_id=$ZOOM_ACCOUNT_ID"
```

The request is a POST to the Zoom token URL. Its `Authorization: Basic` header holds the base64 of the client ID and client secret joined by a colon. The body is form-encoded and carries the `account_credentials` grant type with the account ID. He sets the three environment variables, then runs it.